Before deploying anything, an engineer at an event ticketing company reads the Terraform file that the Claude Console handed her for a new Amazon S3 bucket. She is replacing an older bucket so that the workspace can receive Transcripts and Safety Cases. The file she just got names a role `anthropic-efs-ingest`.

She should leave that file unapplied and contact her Anthropic account team. In customer-owned storage for Enterprise Frontier Safeguards (EFS, in beta), a name like `anthropic-efs-ingest` is a fixed role name. A bucket whose roles are named that way can't receive Transcripts and Safety Cases, and Anthropic doesn't accept a new bucket with fixed role names. On Claude Platform, buckets that can receive them have role names starting with `anthropic-efs-<RoleDigest>-`. The instruction covers any setup file with fixed role names from the **Connect storage** dialog, whether CloudFormation or Terraform.